# Zoom billing reports and invoice reports use different scopes

An integration that pulls both billing reports and billing invoice reports from Zoom is dealing with two endpoints and two granular OAuth scopes. This split is shown in the Reports table of `granular-scopes.md`, which ships in the partner-built Zoom plugin for Claude (repository anthropics/knowledge-work-plugins). Either suffix, `:admin` or `:master`, is listed for each, and the `:admin` pairings read as follows:

```
Get billing invoice reports  report:read:billing_invoice:admin
Get billing reports          report:read:billing:admin
```